**Measuring how many tokens a document takes**

To learn how much context a text will occupy, pass it as a user message to the Claude API's token counter and read `input_tokens`. With the Anthropic Python SDK the method is `client.messages.count_tokens`:

```python
import anthropic

client = anthropic.Anthropic()
MODEL = "claude-sonnet-4-6"
text = "Killifish is the shortest-lived vertebrate."
n_tok = client.messages.count_tokens(
    model=MODEL, messages=[{"role": "user", "content": text}]
).input_tokens
```

The Claude Cookbook's context engineering notebook of March 20, 2026 measures its documents this way with `claude-sonnet-4-6`, storing each count in a dict in memory, keyed by the text, to speed up repeated runs.